**The `actor` field of a Claude Academy enrollment**

`actor` identifies who holds a Claude Academy enrollment returned by the Admin API. For a member, `actor.type` is `user_actor`; Anthropic can add other types. Two fields exist only for a `user_actor`: `actor.user_id`, the same user ID that List members returns, and `actor.email_address`, the member's verified email address, or `null` if they have none.

```json
"actor": {
  "type": "user_actor",
  "user_id": "user_01J3K4L5M6N7P8",
  "email_address": "sam@example.com"
}
```